**Routing incoming MCP webhook POSTs to the right subscription**

A webhook receiver can tell which subscription a delivery belongs to by reading the `X-MCP-Subscription-Id` header, present on each POST under the Model Context Protocol Events extension (SEP-3415, Final, created 2026-10-05). The header's value follows deterministically from the principal, `delivery.url`, the event `name` and the `arguments`, and neither a refresh nor a server restart changes it. Only the server produces it, and clients do not include it in requests. This value is the `id` returned by `events/subscribe`.